The Compliance API activity log of your organization records access to MCP tunnel tokens on Claude Platform. Two kinds of event are written to it: every reveal, which happens when someone clicks the **Show token** eye icon on a tunnel's detail page in the Claude Console, and every rotation, which happens through **Rotate token**. The tunnel token is the secret a tunnel stack uses to dial in from your network. MCP tunnels are in research preview.